When a prompt edit lowers the cost of a Claude app because answers got shorter, the saving comes with a reply-quality tradeoff. The honest report lists two numbers side by side: how much cost dropped and how far the median reply length moved. With both in view, the app's owner can decide whether the exchange is acceptable. Edits that save money in this way are called brevity caps.